Three paragraphs of company history open the system prompt of a freight-tracking vendor's staff chatbot, and the bot's own identity turns up only near the end. The developer wants a tighter way to begin.

Anthropic's AcmeBot example, a role prompt for an enterprise chatbot built on Claude, shows a compact opening:

```text
You are AcmeBot, the enterprise-grade AI assistant for AcmeTechCo. Your role:
```

The first sentence carries three things: a name (AcmeBot), a description ("the enterprise-grade AI assistant") and a company (AcmeTechCo). The words "Your role:" then introduce a bulleted list. Setting the role in the system prompt gives Claude a strong foundation for consistent responses. The freight vendor can keep the shape and swap in its own terms, for instance "You are DockBot, the engineering assistant for Harborline. Your role:", with the duties following as bullets.